While tidying her Mac, a freelance web developer linked a scratch folder to an external drive. Now the commands Claude runs for her come back refused. Claude Code reports `task output swap refused`, meaning the path to the file holding a Bash command's output no longer leads to the file Claude Code created.

She has two ways to recover:

- Restart Claude Code with the environment variable `CLAUDE_CODE_TMPDIR` set to a fresh directory.
- Check her project's directory under the Claude Code temp directory, such as `/private/tmp/claude-501/-Users-you-my-project`. If it is a symbolic link or a directory that shouldn't be there, remove it and restart.

```bash
ls -ld /private/tmp/claude-501/-Users-you-my-project
```

With the second option, she must remove the link or directory itself and leave the link's target alone. In her case the target is the folder on her external drive.